**Q: What is TTFT, and does my big system prompt affect it on every request or just the first one?**

TTFT stands for time to first token, the wait between sending a request and receiving the start of the reply. On the Claude API, each uncached input token adds to it, and it does so on every call that sends that token. A large system prompt that goes out uncached with each request therefore adds its delay each time, not once.

The word "uncached" matters. With prompt caching, a cache read skips reprocessing the cached prefix, so TTFT drops on every call that reads it. The other route is to send fewer tokens by removing the parts of the prompt the task doesn't use.